Custom tools have no progress channel in Claude Managed Agents sessions with async tools (beta). Each call has exactly one result, so a tool that is still running can't report partial status through it. The client passes updates by sending a message instead. That message is read by the primary thread, and this holds even when the call came from a subagent.